**Turning Claude records into a working control**

For Claude Enterprise records to function as a control, somebody has to read them. An organization whose security logs already flow to a SIEM or another central collection point, where a responsible owner reviews them, does not need a new review process for Claude. It can send Claude's data to the same destination, where it joins the sources already under review. The feed to route there is the Compliance API, which carries conversation content along with audit log events.